**Our app generates its own project names like `team:billing`, and I'd like to use them as the project key in the Redis example session store for the Claude Agent SDK for Python. Any problem with that?**

The colon is the problem. The Redis reference adapter uses `:` as its key separator, so a `project_key` or `session_id` that contains `:` can collide with another key, and collisions would mix data across keys.

Whenever you derive either value outside the SDK, make sure it cannot contain `:`. Values that the SDK produces need no such check: the output of `project_key_for_directory()` and the SDK's UUID session IDs are already safe.